A museum's exhibit-research assistant needs different abilities in its two editions. The curator edition should delegate to helpers, launch large background jobs and seek a second model's view. The visitor edition shouldn't launch large jobs at all. The developer wonders where such choices are made.

They belong in the `multiagent` block of each agent's definition in Claude Managed Agents (beta, header `managed-agents-2026-04-01`). The block has a `type`:

```json
{
  "multiagent": { "type": "multiagent_20261001" }
}
```

With this type, an agent can combine subagents (delegated tasks), dynamic workflows (programs that run many agents in the background) and an advisor model, and each can be switched on or off. `subagents` and `workflows` are enabled by default, so the visitor edition must turn `workflows` off. On Amazon Bedrock, the block accepts only the `coordinator` type.